Whether the work passed, and what the grader said about it, arrive together when a grading pass finishes. This applies to Outcomes in the Claude Managed Agents beta, where a second agent grades the session's output against a rubric written by the developer. The verdict is in the `result` field and the written feedback is in the `explanation` field. Both belong to the `span.outcome_evaluation_end` event, shown here in Python.

```python
BETAS = ["managed-agents-2026-04-01"]

with client.beta.sessions.events.stream(session.id, betas=BETAS) as stream:
    for ev in stream:
        if ev.type == "span.outcome_evaluation_end":
            verdict, feedback = ev.result, ev.explanation
            print(verdict, feedback)
```